**Hit 3 months of MCP contributions. Automatic promotion? And can anyone be fast-tracked?**

Promotion is not automatic. The timelines in the Model Context Protocol contributor ladder, set out in SEP-2148 (created 2026-01-15, Final, a historical record of the accepted design), are minimum contribution periods. Examples are 2-3 months of meaningful contributions for Member and 6+ months as a Member for Maintainer.

These minimums exist to protect the project from rapid privilege escalation and to keep the bar for demonstrated commitment high. Actual advancement is discretionary and may take longer in practice. The only guarantee is that it will not happen on a shorter timescale than documented. Fast-tracking is possible solely as an exception, which requires explicit approval from Core Maintainers along with a documented rationale.